The head of a support desk wants to reword the guidance Claude follows in her team's Slack channels. She worries about two things: wiping the name by accident, and what happens to conversations already under way.

Those instructions sit on a Bundle in the beta Claude Tag API, and Update Bundle changes them:

```
POST /v1/organizations/claude_tag/bundles/{bundle_id}
```

This endpoint edits a Bundle's name, description or instructions. Because the update is partial, any field she omits stays as it was, so sending only `instructions` leaves the name alone. If she wants to remove `description` or `instructions` entirely, she sends null or an empty string for that field.

Timing depends on when a session began. A session started after the change picks up the new instructions. One that was already running carries on with the instructions it had at its start.